**Why a sandbox file is missing from your own shell tool**

Suppose `claude-opus-5-6` writes a file with the Claude API's code execution tool and then looks for it with a client-side Bash tool or custom REPL that your application supplies. The file is not there, because two separate machines are involved: Anthropic's sandboxed container handles code execution, and an environment you control handles your tools. Nothing persists across them, including files, variables and other state. The model may occasionally assume otherwise or call the wrong tool. This arrangement is called a multicomputer environment.